**Summarize on the model that is having the conversation**

Routing every summarizing call to the same model that runs the chat, say `claude-mythos-5-1`, is one dependable habit for Claude API compaction (beta header `compact-2026-09-04`). A thinking block that you carry past a summary survives only if all compactions since its creation ran on a model with preserved thinking. A single compaction on a model without it, even two summaries ago, breaks that block if the block already existed then. Summaries made before the thinking was generated have no effect on it. This is the model condition for kept thinking.